**Bash deny and ask rules under sandbox auto-allow**

Bash deny rules and ask rules are Claude Code permission rules that match shell commands, and they can still take effect when sandbox auto-allow is on. Auto-allow normally lets Claude Code approve most sandboxed Bash commands with no prompt. A sandboxed command that matches a deny rule or an ask rule is an exception that Claude Code can still block or ask about. One ask rule of this kind is:

```
Bash(git push *)
```